The Default Attack Surface Reduction stage of Anthropic's Claude Security plugin for Claude Code gives Claude a rule for ranking candidates, which are pieces of code reachable in the default configuration but unused by default functionality. Priority is code complexity times exposure. Pre-auth 0-click parsing code, reachable without authentication and without any victim action, comes first.